Ravi supports a team that uses Claude Code and Cowork. Users quote status messages that Claude sent them partway through a task, but he cannot find those messages among the replies in his logs.

When Claude sends a message through a successful call to `SendUserMessage` or Cowork's `mcp__cowork__send_user_message`, Claude Code v2.1.332 or later logs a `claude_code.assistant_response` OpenTelemetry event that has a `tool_use_id`. Its `response` attribute holds the message text. These events are received only while response text is included, and that text is redacted by default, so Ravi enables it:

```bash
export OTEL_LOG_ASSISTANT_RESPONSES=1
```

Claude Code logs the event before `PostToolUse` hooks run. The `tool_use_id` value is the same as on the call's `claude_code.tool_result` event, which lets Ravi match a message to its tool call.